**Am I right that wording problems in a Deck Check Report come with replacement text, and that formatting problems are listed somewhere separate?**

Yes on both points. The report template of the ib-check-deck skill (Pitch Agent plugin, in Anthropic's anthropics/financial-services repository) puts Language Polish entries under Important Issues. Each gives the issue type, the slide, the current quoted text and a suggested replacement. Formatting entries sit under Minor Issues and give the issue type, the slide, and a description and fix.

```markdown
## Important Issues

### Language Polish
1. **[Issue type]** (Slide X)
   - Current: "[quoted text]"
   - Suggested: "[replacement]"

## Minor Issues

### Formatting
1. **[Issue type]** (Slide X)
   - [Description and fix]
```